**A 400 error that may mark the point of no return**

An error response doesn't always mean that nothing happened. For a customer-owned Amazon S3 bucket in `draining` status under Enterprise Frontier Safeguards (EFS, in beta), the first Admin API delete of Anthropic's record of the bucket, its External Storage, comes back as a 400. Fetch the record afterward and look at `status.removal_started`. A `true` there says you can no longer undo the removal, while `false` sends you to the error's message for what to do. The 400 carries the code `external_storage_in_use`.